Claude for Teachers can be deployed across a whole US K-12 school or district. In that case an authorized administrator sets up a Claude Enterprise organization for the teachers, and the organization is free. The people expected to do this setup are district technology leaders and school IT staff who are authorized to set up technology for the school or district.